**Signed compaction blocks and web fetch URL sources in PHP**

Beta support for signed compaction blocks reached PHP on 2026-09-15, paired with a parameter named `compaction`. On that date the web fetch tool received `url_sources`, and `input_transformations` gained a new kind of entry in beta, called `thinking_mismatch_allowed`. A project that needs any of these three from the Anthropic PHP SDK can trace them to version 0.49.0.